If you mounted `/data.csv` into a Claude Managed Agents session and later list that session's files through the Python SDK's beta Files API, expect your mounted input to be in the results next to what the agent produced. Code that collects outputs therefore should not download every entry blindly. Filter on each entry's `downloadable` attribute and keep those where it is true:

```python
files = client.beta.files.list(
    scope_id=session.id,
    betas=["managed-agents-2026-04-01"],
)
outputs = [f for f in files.data if f.downloadable]
```